An education startup has a math tutor built on the Claude API with a calculator tool. A student asks for "10 + 10" and "30 + 30" in one message, and the developer, Hana, notices that her Python code only computes the first sum because it assumes one request per reply.

Claude can ask for several tools within a single response. The response's `message.content` is a list of blocks, and for this question it can hold a TextBlock followed by two ToolUseBlocks, one for "10 + 10" and one for "30 + 30". A ToolUseBlock is a single request to run a tool. Hana's code has to go through the list, run each tool use block on its own, and return a separate tool result block for each, so this reply produces two results rather than one.